**Troubleshooting: after fixing an agent flagged by risk detection**

These entries apply to Claude Managed Agents, after an administrator has changed an agent that risk detection flagged.

**Symptom: a session still has a tool that was turned off on the agent.**
A session retains the tools it was started with, so editing the agent leaves existing sessions as they were. Interrupt the ones that are running. For every session belonging to the agent, either update its tools or archive it.

**Symptom: something still refers to the pre-fix version of the agent.**
Check the coordinators and clients that use it. Any that pin the old version have to be updated as part of the cleanup.

**Symptom: the agent was resumed, but its sessions' sandboxes are gone.**
This is expected. Pausing ends the sandboxes of all of the agent's sessions, along with stopping running sessions and blocking new ones. Resuming does not restore a sandbox.

**Symptom: a session that the pause stopped hasn't continued since the resume.**
A stopped session picks up at its next message. New sessions are allowed to start again once the agent is resumed.

**Symptom: the agent is paused again after being resumed.**
See whether risk detection's automatic pause is on. While it is, the next check is able to pause the agent a second time.